# Briefing: who does what among the m5-onboard scripts

Anthropic's claude-plugins-official repository includes the cwc-makers plugin, whose m5-onboard skill provisions M5Stack ESP32 devices. Five scripts cover its six stages. `detect.py` handles both Detect and Identify, `fetch_firmware.py` handles Fetch firmware, and `flash.py` handles Flash. The last two stages are optional: `install_apps.py` for Install apps, and `smoke_test.py` for a check of I2C, the LCD (a test pattern), the speaker (a beep) and the buttons.

**Getting the firmware.** The UIFlow 2.0 binary comes from a query to the M5Burner manifest API and lands in the system temp directory. It stays cached across runs. Clearing that cache is safe at any time, since `fetch_firmware.py` downloads the file again.

**Writing it.** The core command in `flash.py` is:

```
esptool write_flash 0x0 <image>
```

Boards with a UART bridge chip run it at 460800 baud, and native-USB ESP32-S3 boards at 115200 with `--no-stub`. Raising either to 921600 is ruled out. By the skill's account, the CH9102 bridge drops sync on `erase_flash` at that speed, and the stub-baud-bump path on native USB causes "Lost connection" partway through, which makes the slower no-stub route quicker overall.

**Talking to the board.** The helper `mpy_repl.py` wraps paste mode for the MicroPython REPL: Ctrl-E opens it, the block is sent, and Ctrl-D runs it. Multi-line code needs this, because a `try:`/`except:` fed line by line piles up indentation without end.

**What runs afterwards.** The installed bundle's `main.py` sits in `/flash/`, takes charge of boot and shows a simple menu over `/flash/apps/`. It stays away from BLE entirely, leaving the controller untouched for the chosen app.